**I need to pull vendor names and totals out of a huge pile of scanned invoices, fast. Is there a Claude model meant for that kind of grind?**

Claude Haiku 5.5 is designed for it. Anthropic released the model on October 7, 2026, for high-volume, latency-sensitive work, and extraction is one of its named uses, along with classification, routing, and subagent tasks (jobs that a main agent delegates to a helper model).

Scans fit the model's input types: Claude Haiku 5.5 accepts text and images, and it responds with text. You can send an invoice image with written instructions and get the extracted fields back as text. On the Claude API, the model ID is:

```
claude-haiku-5-5
```